**Q: I'm fairly new to Claude. I started a chat outside any project, and I assumed it has to stay there. Do I need to start over inside the project?**

Not necessarily, because chats can be moved on some plans. According to the Claude changelog, you can move your own chats into your private projects. The feature is in beta, and it is offered on the Pro, Max, and Ultra plans.

Two limits are built into that description. The chat being moved is your own, and the destination is one of your private projects. If you are on Pro, Max, or Ultra and both conditions hold, the beta lets you bring the existing chat into the project.